Farida manages encryption keys for an energy analytics company. One region of a project that uses Claude on Google Cloud's Agent Platform has retired a key held in the company's Google Cloud KMS, and her usual habit is to switch off old keys straight away. She wants to know whether this one has to wait.

It does. The Claude API's beta Google-managed project Data Controls API describes such a key with a `BetaGoogleManagedProjectRetiredKey` object, which stands for an encryption key that a region has retired. The instruction attached to it is short: "Keep the key usable until `expires_at`."

Retired therefore does not mean ready for removal. Farida reads the `expires_at` of the retired key, leaves the key in working order until then, and makes sure that none of her own cleanup jobs makes it unusable earlier.